`rbac_group_managed_settings_not_found` is an error code in the beta Claude Code Managed Settings API, and it means that the RBAC Group in question has no Claude Code managed settings. It comes with HTTP status 404. Its `details` object, of type `BetaRBACGroupManagedSettingsNotFoundErrorDetails`, contains the same code:

```json
{"error_code": "rbac_group_managed_settings_not_found"}
```